**Replaying Claude Sonnet 5.5 thinking blocks from another account**

*A partner company sent us saved conversations, thinking blocks included, to continue with our own Claude API account. Will those requests error out?*

They'll succeed, but the model won't see the partner's thinking. Thinking blocks produced by Claude Sonnet 5.5 are tied to the model and the conversation, and they work only in the account that produced them or in an account linked to it. When any other account sends one, the API drops the block before it reaches the model and lets the request go through. A successful response therefore doesn't show that the blocks were used. This account restriction doesn't affect blocks from earlier models.